A sailing app's tide-table agent is about to ship in a container, and the engineer has an empty network-rules file to fill. The agent drives a browser through the browser toolset of the Anthropic Python and TypeScript SDKs, which is in beta. Its egress policy, the outbound limits that the container's network enforces, has three parts:

- Block link-local and private address ranges in both IPv4 and IPv6. The cloud metadata address `169.254.169.254` falls within these.
- Permit outbound connections only to hosts the task needs. If the rules match IP addresses, resolve the allowed hostnames when the container starts.
- Permit DNS only to the container's resolver.

Writing these is the deployment's responsibility; the SDK doesn't apply them. If they are enforced outside the container, by a cloud firewall for instance, loopback traffic inside the container stays invisible to them.